**Q: To confirm my DCF case selector works, I need a special test script, right?**

No special script is called for. The DCF Model Troubleshooting Guide in the dcf-model skill of Anthropic's anthropics/financial-services repository describes a manual test: change the selector cell by hand and verify that the projection values update. The case selector is the cell that switches the model between scenarios, and the guide says it should contain 1, 2, or 3. You could, for example, change it from 1 to 2 and watch whether the projections move. If they stay the same, the guide's other checks apply, covering the row range and selector cell in the INDEX/OFFSET formulas and the use of absolute references such as `$B$6`.